**`defer_loading` is placed differently on a toolset**

`defer_loading` is one of the optional properties available on a single Claude API tool definition, along with `cache_control`, `strict` and `allowed_callers`; those four are part of a larger set. Placement changes for a client toolset, meaning the single nameless `tools` entry that declares the fixed member tools of computer use or browser use. There, `defer_loading` is set for each member tool, whereas `cache_control` and `allowed_callers` are accepted on the toolset entry itself.